**The environment that `StdioClientTransport` passes on**

`StdioClientTransport`, the stdio client transport in v2 of the MCP TypeScript SDK, gives the child server process only a safe default environment: `PATH`, `HOME`, and similar variables. API keys and other settings that the server needs must therefore be passed explicitly in the `env` option. The pattern spreads `getDefaultEnvironment()` and then adds the server's own variables:

```typescript
new StdioClientTransport({
  command: "node",
  args: ["dist/index.js"],
  env: { ...getDefaultEnvironment(), EXAMPLE_API_KEY: process.env.EXAMPLE_API_KEY ?? "" }
})
```

Both names are imported from `@modelcontextprotocol/client/stdio`.